Giving different users different `available_models` or `disabled_features` in the Claude Office add-in cannot be done with extension attributes on Anthropic's Entra app, which covers only eight keys. The same holds for `azure_api_key`, `inference_headers`, `gateway_api_format` and the `otlp_*` telemetry keys. Such settings have to be returned by a service that validates each user's Entra token and so knows who is asking. That service is the bootstrap endpoint, and every user reaches it through one common `bootstrap_url` set in the manifest.